Turning off one built-in tool while leaving the toolset on by default takes two settings in Claude Managed Agents. When calling `client.beta.agents.create` in TypeScript, the developer writes the exception as a named item such as `{ name: "web_search", enabled: false }`, and writes the baseline as `{ enabled: true, permission_policy: { type: "auto" } }`. Both sit inside the `agent_toolset_20260401` tool entry: per-tool items go in the `configs` array, and the baseline goes in `default_config`.